Having the Claude Messages API rerun a refused request on another model takes more than the `fallbacks` field, because server-side fallback is in beta and needs a beta header. This Python SDK call names a fallback model and opts in through `betas`:

```python
client = anthropic.Anthropic()

response = client.beta.messages.create(
    model="claude-opus-5-5",
    max_tokens=1024,
    fallbacks=[{"model": "claude-opus-5"}],
    messages=[{"role": "user", "content": "How do I prevent buffer overflows in C?"}],
    betas=["server-side-fallback-2026-07-01"],
)
```

Either of two values meets the requirement: `server-side-fallback-2026-06-01` or `server-side-fallback-2026-07-01`.